A podcast show-notes service has moved customer signups from a founder's laptop to a scheduled job in the cloud. The founder signed in interactively when he did it by hand, and now he wonders what the unattended job should authenticate with.

The service offers Enterprise Frontier Safeguards (EFS) to its customers, so the job makes EFS onboarding calls, meaning the user profile and eligibility list calls that onboard a customer. Claude Platform names two credentials for them, split by where the calls run:

- A person working on their own machine uses CLI sign-in.
- A workload, such as this scheduled job, uses a Workload Identity Federation token with the `workspace:developer` scope.

The founder keeps CLI sign-in for the occasional manual signup and gives the job a federation token scoped `workspace:developer`. Either credential can be for any workspace in the organization that carries his customers' traffic.